**Once Terraform owns our Claude Tag settings, they're locked against manual changes, correct?**

We moved our Slack channels to the `anthropic_beta_claude_tag_*` resources in Anthropic's Terraform provider, and I told everyone that editing by hand no longer works.

That's not how it behaves. Terraform acts after the fact: a manual edit goes through, and the next `terraform apply` undoes most changes made outside Terraform. The feature that acts beforehand is Claude Tag read-only mode, which stops most manual edits before they happen. Both cover most cases rather than every case. If you want edits prevented instead of reverted later, use read-only mode. The Claude Tag API that these resources call is in beta and available only to Claude Enterprise organizations.